**`API_TOKEN` in the Docker Compose setup run of an MCP tunnel**

`API_TOKEN` carries the setup token for the correct tunnel into the setup component of a Claude Enterprise MCP tunnel on Docker Compose. Run this from the deployment directory and paste the token when prompted:

```bash
(
  printf 'Setup token: '; read -rs API_TOKEN; echo
  export API_TOKEN
  docker compose run --rm -T -e API_TOKEN setup </dev/null
)
```

Setup writes its certificate authority (CA) and the proxy's server certificate to `data/`, and it keeps a CA that is already there. The log's last line is `init completed successfully`.